"In hours, not weeks" is the timescale Anthropic gives for producing publication-quality workbooks and slides with the help of Claude in Excel and PowerPoint. The company pairs it with a broader statement, that moving from raw data to polished outputs ready for publication is open to anyone who has Claude as a thinking partner. Both claims come from Anthropic's description of its on-demand webinar, "How to transform work with Claude for Excel and Claude for PowerPoint."